`budget_reached` shows up at two levels of a Claude Managed Agents event stream, in a fixed three-step sequence:

1. `session.thread_status_idle` with `stop_reason: budget_reached`, sent for each thread as it pauses.
2. `session.usage`, a snapshot of cumulative usage and tracked list cost.
3. `session.status_idle` with `stop_reason: budget_reached`.

A thread whose last request both crosses the cap and completes its turn reports `end_turn` in the first step instead, so the third event is the dependable signal of the pause.